**Running, final or failed: which first answer does a call get?**

The tool's name decides, in Anthropic's Python async tool loop for the Claude Messages API. The slow tool, `run_tests`, is started and instantly gets a running result that says the work is still going:

```python
case "run_tests":
    first_results.append(start_tests(call.id, call.input))
```

The quick tool, `list_packages`, gets its final result with no delay, whether or not a test run is in progress. A name the program doesn't recognize gets the content `Unknown tool: <name>` with `"status": "failed"`. The statement that picks among these answers is `match call.name`.